Before sending annual reports to Claude, a financial analyst's team crops every bar chart out of the PDF and attaches the pictures separately. They assume only the words get through, and in one report the quarterly revenue appears nowhere except a chart.

The cropping is unnecessary on the Claude API. For every page of a PDF sent in a document block (a content block with `type` set to `"document"`), the API gives Claude two things: the page's text as a string and an image of the page. Because Claude has the page image, it answers questions about charts and diagrams as well as about the written text.

The team can send the whole report, follow it with a text block asking which quarter had the highest revenue, and Claude can answer from the bar chart.